A provider-network manager wants to know whether the plan's claims screening checks for providers excluded by the federal Office of Inspector General (OIG), and how fresh that list stays.

The fraud-detection skill in the anthropics/healthcare repository keeps OIG exclusions in a table named `leie`, which feeds two detectors, D3 and D10. The list comes as a CSV file on a monthly cadence from this address:

```
oig.hhs.gov/exclusions/downloadables/UPDATED.csv
```

The URL is stable. Some CMS files the skill uses carry a date or version in their names that must be looked up again, but this one has neither, so the same address serves every month. It is fetched with the rest of the reference data by `node scripts/fetch-reference.js <quarter>`.